**Before I write any code: what's the order of operations for tagging a claude.ai project through the Admin API?**

For Claude Enterprise project tags (beta), there are four steps:

1. Look up the tag key, the reporting category such as `cost_code`.
2. Add your value, such as `CC-4410`, to the tag key's list if the key requires that. This applies when the key accepts only listed values and yours is missing.
3. Find the ID of the project.
4. Set the tag on the project.

From then on, reports count that project's usage under the value you set. The tag key must already exist, created by an organization owner in claude.ai.